**Content attributes and `anthropic.content.truncated`**

Attributes tagged Content are OpenTelemetry span attributes that appear only on spans with Full content, whether the Anthropic SDK or the Claude API emits the span. Content that's too large is shortened by the SDK and the API to fit the content limits, and the span then has `anthropic.content.truncated` set to `true`. One more exclusion applies: when Anthropic's safeguards withhold content from a response, the API's spans leave that content out as well.